An event that is not fatal, not life-threatening and does not require hospitalization can still be classed as serious in a clinical trial. Appropriate medical judgment decides: the event may be considered serious when it may jeopardize the participant and may need medical or surgical intervention to prevent a listed serious outcome, such as death or inpatient hospitalization. This provision for important medical events belongs to the 21 CFR 312.32(a) definition of a serious adverse event, reproduced in the NIH/FDA clinical protocol template in the clinical-trial-protocol skill of Anthropic's anthropics/healthcare repository.